**Questions and answers: reconciling a project export from the Compliance API**

These answers concern remote sessions in the new projects experience, which Claude Enterprise organizations list through `GET /v1/compliance/apps/sessions/remote`. The `project_ids[]` filter limits that list to specific projects.

*Why does my filtered result contain a `cowork_remote` session?*
`product_surface` names the product that created a session. The filter brings back most sessions that moved in from a classic project, and those keep the value they had. Scheduled task runs with a separate session keep theirs as well, and for a Claude Code scheduled task run that value is `null`.

*Which scheduled task runs should I expect?*
Runs that happen within the project conversation or a thread are returned. Runs with their own session can be returned, provided they began on or after November 24, 2026.

*A project session started another session for a user. Where is it?*
The filter excludes such sessions, with threads on a user's machine as the exception. The project's `chats_count` leaves them out of its total too.

*My `order_by=updated_at` poll never told me a session was archived. Is that a fault?*
No. That poll, which can't take the project filter, sorts by latest transcript activity. Neither a status change nor a deletion moves `updated_at`, so neither is reported.

*Can the poll miss real activity?*
In rare cases it can, when an activity time is recorded late or not recorded, and no error signals the miss. List every session in the default order from time to time as well. Fetching a transcript from the messages endpoint doesn't rely on the recorded activity time.